**Q: Is it true that 1:1 prep in the Common Room manager-report skill gives talking points and not only numbers?**

Yes. For one rep, the manager-report skill in the partner-built Common Room plugin outputs 2–3 talking points drawn from the numbers, along with several other items. The rep's numbers appear beside their previous period. An 8-week trend is given in one line, built from weekly data in which missing weeks are filled with 0 and listed oldest first. Top plays come from `records` by `["segment"]` with `repMetrics: ["recordsActioned"]` over the last 4 weeks. The prep also lists five recent actions, with names and titles, and the coaching flags that apply, which compare the rep only with their own earlier weeks.